**Migration options in the email-agent demo**

The SQLite CLI, `bun run -e` and a TypeScript program are the three ways to run a database migration in the email-agent demo of the anthropics/claude-agent-sdk-demos repository. A migration here is an SQL file that evolves the email database schema. The manual option feeds the file to the `sqlite3` command. The Bun option passes an inline script to `bun run -e`. The programmatic option puts the same logic in TypeScript code that imports `bun:sqlite`. All three apply the SQL to `database/emails.db`.